**Q: The tech-news-embeddings dataset already ships with embeddings, so I assume the Claude and MongoDB RAG cookbook loads those into MongoDB as they are. Right?**

It doesn't. The Claude Cookbook tutorial from March 2024 discards the original `embedding` column before ingestion, because it generates new vectors with a VoyageAI embedding model. It also drops the `_id` column, which later steps don't need. Both removals use pandas in Python on `combined_df`, the DataFrame that holds the downloaded articles:

```python
combined_df = combined_df.drop(columns=["_id"])
combined_df = combined_df.drop(columns=["embedding"])
```

The `embedding` column that eventually reaches MongoDB is therefore a rebuilt one, containing VoyageAI vectors.